A newsletter editor who scripts in Ruby asks Claude for a short intro paragraph over a streamed request. She needs only the finished wording to paste into her template. Her script appends each fragment to a variable and then waits for the loop to end.

With the Anthropic Ruby SDK, one call replaces that loop. `client.messages.stream` returns a `MessageStream`, and its `accumulated_text` method blocks until the stream has been read to completion, then returns all `text` content blocks concatenated together.

```ruby
stream = anthropic.messages.stream(
  max_tokens: 1024,
  messages: [{role: :user, content: "Write a two-sentence intro about spring gardening."}],
  model: :"claude-sonnet-5-6"
)

intro = stream.accumulated_text
puts(intro)
```

Here `anthropic` is her SDK client. Only `text` blocks go into the result. When she wants the full `Message` object instead, `accumulated_message` returns it.